**Q: I assumed `` `tool_result` blocks must come before other content `` was Claude reading my conversation and objecting to it. Is the model producing this?**

No, Claude never saw that request. The Messages API returns this error before it calls Claude, as an HTTP 400 with the type `invalid_request_error`. With async tools, it means text, an image or other content precedes a late result, which is a `tool_result` sent after a call's first running result. The fix is in how you order `messages`, not in your prompt.

Batch processing is an exception, because it doesn't support async tools. In a batch, a request with the wait tool or a `tool_result` block's `status` field ends with an `errored` result instead of a 400, so send it outside a batch.